The legacy code in the integration modernization example of Anthropic's Code Modernization Playbook is a Bash script. It logs into an FTP server, downloads partner CSV files with `mget`, and then loops over them one at a time, running a Perl script on each with no error handling and moving the file into a processed folder.

```bash
# Original FTP-based Integration
#!/bin/bash
# Partners upload CSV files to FTP every 4 hours
ftp -inv $FTP_SERVER << EOF
user $FTP_USER $FTP_PASS
cd /inbound
mget PARTNER_SHIPMENT_*.csv
bye
EOF

# Process each file sequentially
for file in PARTNER_SHIPMENT_*.csv; do
  ./process_shipment.pl $file  # No error handling
  mv $file ./processed/
done
```